**The session whose instructions were a file path**

While debugging a game-lore writing tool, a developer starts a Claude Managed Agents session from the terminal and overrides the agent's system prompt. He passes the body on stdin, with `system: "@./prompt.txt"` nested under `agent`. The session receives the path itself as its system prompt.

Anthropic's `ant` CLI normally replaces a string starting with `@` with the named file's contents. A stdin body, however, can't load a file into some nullable strings inside an object. `agent.system` on `ant beta:sessions create` is one of them, and the path is sent as plain text.

The fix is to move the whole object out of stdin and pass it as a flag to `ant beta:sessions create`, where the file does load:

```sh
--agent '{type: agent_with_overrides, id: ..., system: "@./prompt.txt"}'
```

The `...` stands for the agent's ID.